**Converting async calls to ordinary calls: the procedure**

Turning async calls into ordinary calls is a repair that several Claude Messages API async tool errors require. First, end each running call by waiting for its final result or ending it yourself. Next, replace each call's first result in `messages` with one final result holding the output Claude should keep, with no text saying that the call is running. Then delete the call's late results (its later follow-up results) and any `user` message left empty. Add a `user` message if Claude's response now comes last. On a message thread, edit your own copy and replay it in a new create request. These edits invalidate the prompt cache.